`onSlashCommand` is the method that the Zoom Rivet multi-client example, from the Zoom plugin in Anthropic's knowledge-work-plugins repository, uses to register chatbot slash commands. It is called on `chatbotClient.webEventConsumer` with a command name and an async handler. The handler's argument provides `say`, a function for replying, and `payload`. The `help` command destructures only `say`:

```javascript
chatbotClient.webEventConsumer.onSlashCommand("help", async ({ say }) => {
  await say("Rivet bot ready.");
});
```